The beta header of the Admin API for project tags is `ce-project-tags-2026-10-09`. The feature that it identifies has beta status and lets an organization's systems manage project tags, which are labels on claude.ai projects made of a tag key (a category such as `cost_code`) and a value (a code such as `CC-2075`). Only eligible Claude Enterprise organizations have access. The Claude Help Center article "Track spend by cost code with project tags" is the place to check whether an organization is eligible.